**Q: I assumed a tool's result in the Python Agent SDK was always a plain string, so I call `.strip()` on it. A colleague says that's unsafe. Who's right?**

Your colleague is right. The result of a tool execution is a `ToolResultBlock`, and its `content` field can be a string, a list of dictionaries, or `None`, which is the default.

```python
@dataclass
class ToolResultBlock:
    tool_use_id: str
    content: str | list[dict[str, Any]] | None = None
    is_error: bool | None = None
```

Only `tool_use_id`, a string, has no default. The `is_error` field is optional too and can be `True`, `False`, or `None`. Test the type of `content` before using string methods:

```python
if isinstance(block.content, str):
    print(block.content.strip())
```